**Debugging a miss in Claude prompt caching: my previous request cached at block 15, the new one has `cache_control` on block 35, and the earlier blocks are identical. No hit. Why?**

You're one position out of range. From each breakpoint (a block marked with `cache_control`), the system checks at most 20 positions, with the breakpoint counted first. Starting at block 35, that means blocks 35 through 16. The entry at block 15 is never examined. Any breakpoint 20 or more blocks beyond the last write misses this way.

To fix it, keep the breakpoint on block 35 and add another on block 15. The second one opens its own lookback window at block 15, and that window finds the entry the earlier request left.